**URL mode elicitation: client rules for opening links**

URL mode is the form of Model Context Protocol (MCP) elicitation in which a server provides a URL for the user to open, for flows such as credential entry or third-party OAuth authorization. Elicitation is the feature that lets servers request input from users. In protocol version `2026-07-28`, a client handling URL mode shows the full URL, gathers the user's explicit consent before opening it, and never fetches the URL automatically. The decision to visit the address rests with the user.